The habit-review lesson of Claude Academy's "Introduction to Claude Tag" course defines what practice should leave you with. You will have answered its team-habits checklist for one channel, and you will have posted the message to Claude that gets the first gap started. A gap here is a habit that you and your team do not yet follow with Claude in that channel.